Two Haiku models (Claude Haiku 5.5 and `claude-haiku-4-5-20251001`), three Sonnet models (Claude Sonnet 4.6, Sonnet 5 and Sonnet 5.5) and five Opus models (`claude-opus-4-5-20251101`, Claude Opus 4.6, Opus 4.7, Opus 4.8 and Opus 5) can respond on the Messages API without reasoning first. Zero data retention, or ZDR, is available for this capability, though Covered Models face restrictions. The capability has stable status, and its name is turning off thinking.